# Interface copy: labels for a chat viewer built on the Compliance API

This spec sets the wording for an internal viewer that displays claude.ai chats of a Claude Enterprise organization. Each label avoids a claim that the API data can't support.

**Tag panel.** Show each key and current value from the chat's `tags` object, such as `cost_code` and `CC-4410` from `{"cost_code": "CC-4410"}`. List chats and Get chat messages both supply it, and it is always an object, never `null`. Users set these tags on chats that aren't in a project.

- For `{}`, write "No tags returned", not "Never tagged". An untagged chat gives `{}`, but so do other cases.
- When `deleted_at` is set, add "Chat deleted", because a deleted chat returns `{}`.
- In an organization that isn't eligible for tags, hide the panel, since its chats return `{}` as well.

**Image attachments.** Caption them "Copy stored by claude.ai". Avoid "Original upload": the file content endpoint can serve a processed copy of an image.

**Document attachments.** Choose the icon after inspecting the downloaded bytes. A chat document named like a Word file, a PowerPoint file or a PDF may be stored as extracted text, while its name, `mime_type` and `Content-Type` still point to the original format. In that case write "Extracted text; original not available through the Compliance API", and offer no button for the original.

**Chats that continue in a session in the cloud.** Title the file list "Files in this chat", not "All files created". Files that remain in the session, such as a script's intermediate output, are missing from `files` and `generated_files` and can't be downloaded. Build no "Connections" tab either. No endpoint lists attempted network connections, and network activity is visible only in returned tool calls and results.